A server author, Nkechi, keeps a hand-written list of which client applications she believes can handle an advanced behavior of her Model Context Protocol (MCP) server. The list goes stale often, and any client missing from it gets treated according to a guess.

MCP's answer is capability negotiation: participants declare what they support, and the protocol adapts rather than assumes. It is how the MCP design principle "interoperability over optimization" becomes concrete. That principle exists because MCP clients, servers and models vary widely in sophistication, and it favors features that degrade gracefully over ones that need every participant to be equally capable. Nkechi can retire her list and let what each client declares decide the matter, using the advanced behavior when support is declared and a simpler path when it is not.